**How much a Claude skill can cover**

A Claude skill, meaning a set of written instructions that Claude opens when a job matches, can cover one step or several steps that belong together. Splitting a decision letter into numbered comments, grouping them and labelling each one is an example of related steps in a single skill. For ideas on what to turn into a skill, Claude Academy's AI Fluency for Scientists (beta) course suggests thinking of the jobs you repeat most often.